**Does demoting an administrator shrink what their keys can do?**

It does not. Suppose a Claude Enterprise administrator created a key with `write:members` and later moves to a lower role. The key remains active and keeps `write:members`. The outcome is the same if that person is removed from the organization or deprovisioned by the identity provider, and waiting will not help, because keys created in claude.ai never expire. The reason is ownership: Admin API keys belong to the organization, not to individual users.